**Q: I've just installed scvi-tools and don't have any data of my own ready yet. I assume I can still test the setup with some sample dataset?**

You can. The scvi-tools environment setup reference in the bio-research plugin (GitHub repository anthropics/knowledge-work-plugins) tests an installation with a sample dataset, loaded through `scvi.data.heart_cell_atlas_subsampled()`. The result is stored in a variable called `adata`, and printing `adata.shape` confirms that the data loaded:

```python
import scvi
import scanpy as sc

# Load test dataset
adata = scvi.data.heart_cell_atlas_subsampled()
print(f"Loaded test data: {adata.shape}")
```

Loading the data is the first part of the reference's quick test, which goes on to create an scVI model and train it for one epoch.